**Q: I thought any platform offering zero data retention on top of the Claude API always had to screen its own customers for eligibility. Are there cases where it doesn't?**

There is one. If Anthropic has told you that your end customers (the customers who use Claude through your product or platform) apply to Anthropic for zero data retention (ZDR), you don't check their eligibility yourself. You let them apply instead. This path depends on Anthropic having told you so. In the other path of user profile setup, a platform that offers ZDR in promptable offerings on certain models accepts terms covering its end customers' traffic, then checks which end customers are eligible and splits its traffic into workspaces.